An operator sometimes has to switch modes or inject state partway through a Claude API conversation. Rewriting the top-level `system` parameter is the wrong tool, since prompt caching matches on a prefix and any byte changed there invalidates everything after it. On a model that supports the feature, leave `system` alone and add the new instruction to `messages` under the role `system`, for example `{"role": "system", "content": "Terse mode enabled - keep responses under 40 words."}`. This keeps the cached prefix and gives the instruction operator authority; it is called a mid-conversation system message.